**Typing server paths on Windows**

Luis, an IT administrator, copies a folder location out of File Explorer on his Windows machine, pastes it into his launch command with its single backslashes, and the chatbot does not get its server running. He is using the TypeScript client from the Model Context Protocol (MCP) tutorial "Build an MCP client", which takes the MCP server's start command as arguments.

On Windows, the path should use forward slashes (`/`) or escaped, doubled backslashes (`\\`). Either format works:

```bash
node build/index.js node C:/projects/weather/build/index.js
node build/index.js node C:\\projects\\weather\\build\\index.js
```

In both lines, `node build/index.js` runs the client, and the second `node` plus the path is the command that starts a Node.js server. Luis rewrites his pasted path in one of these two forms. If trouble remains, he runs the server command by itself to check that it starts.